**Keeping the requested audience and the matched audience aligned**

An Azure Kubernetes Service (AKS) pod asks Microsoft Entra for a token addressed to the Claude API audience, and the Anthropic federation rule later checks that the token's `aud` claim equals the rule's `audience` exactly. Decode a real Entra token and copy `aud` into the rule as it appears. For v2.0 tokens, the copied value is a bare GUID, while the request wraps that GUID in the scope `api://<APP_ID>/.default`. The GUID in both places is `<APP_ID>`, the client ID of the audience app registration.